**Claude Code flickers in my terminal. Can I change how it draws, and switch back later?**

Try the `/tui` command, which sets the terminal UI renderer and relaunches Claude Code into it. Passing `fullscreen` enables the flicker-free alt-screen renderer:

```
/tui fullscreen
```

To return to the classic renderer, pass `default`. On v2.1.327 or later, `classic` selects it as well. Running `/tui` with no argument prints the renderer that is currently active, which is handy for checking before you switch. Either switch involves a relaunch into the chosen renderer.